**Q: Anything in Claude for Financial Advisors for prospecting?**

Yes, the FINNY connector. FINNY is a growth and prospecting platform, and its connector is one of the new ones in Anthropic's Claude for Financial Advisors, a suite in which connectors give Claude access to the providers advisors rely on. The FINNY connector links Claude to an advisor's campaign results, broken out by channel and by sequence step. Advisors can also use it to enrich prospect lists from their CRM, or they can upload new lists directly in Claude.